**Sequencing a deployment so the first reply is not a cache miss**

Suppose a coding assistant restarts after a deploy, and the first person to type a question would wait while a long system prompt is processed uncached. To lower that first time-to-first-token, the service can send the Claude Messages API a request with `max_tokens: 0` during boot, wait for it to return, and only then begin forwarding user messages. A scheduled interval can drive the same call. This technique is called cache pre-warming. It is billed as a cache write when the prefix is not yet cached, with zero output tokens.